The `scope_id` parameter takes a Claude Managed Agents session ID, such as `sesn_abc123`, in the query string of `GET https://api.anthropic.com/v1/files`. With it, the endpoint lists the files associated with that session. The request includes the Managed Agents beta header alongside the API key and version:

```bash
curl "https://api.anthropic.com/v1/files?scope_id=$SESSION_ID" \
  -H "x-api-key: $ANTHROPIC_API_KEY" \
  -H "anthropic-version: 2026-10-21" \
  -H "anthropic-beta: managed-agents-2026-04-01"
```